**The Configure page in Claude Tag**

The Configure page is where a channel's Claude Tag features are visible and can be managed: connections, memory, channel instructions, untagged replies and routines. It opens from the Configure link under any Claude reply. Every channel has a Configure page of its own, and what a member can change on it depends on how the organization has set it up.